**Link elicitation for secrets**

A link elicitation is a Model Context Protocol (MCP) request in which a server asks the person using Claude to open a URL in their browser during a tool call. On specification version 2026-07-28, it's the kind of request to use for anything secret, such as a password or an API key. The other kind, a form that Claude builds from the server's schema, is wrong for secrets for two reasons: the MCP specification forbids secrets in a form, and Claude doesn't mask form fields on screen in a chat conversation.